**One required value that can't be skipped when creating a credential**

A self-hosted Claude Managed Agents server won't create an environment variable credential, the kind that gives a sandbox a placeholder in place of a secret, unless the request declares `{"header": true}` as the injection location. Leaving the declaration out breaks a server rule, and the reply is a `400` error identifying the field. That field is `injection_location`. Java and PHP code writes it `injectionLocation`, while C# and Go code writes `InjectionLocation`.